**Q: Full tool list for the Planday integration in Claude?**

The early-access Planday integration for Claude provides 12 tools, which are the named operations Claude can use on a connected Planday account:

- `approve_shift_swap`
- `assign_shift`
- `create_draft_shift`
- `get_working_time_rule`
- `list_absence_accounts`
- `list_absence_policies`
- `list_departments`
- `list_employees`
- `list_shifts`
- `list_working_time_rules`
- `profile`
- `publish_draft_shifts`

These sit alongside the integration's four core capability areas, which its Claude marketplace listing names as Scheduling, Employees, Absence and Compliance.